**Claude Opus 4.5: a lone exception, now deprecated**

Claude Opus 4.5 (`claude-opus-4-5-20251101`) is the single extended-thinking-only Claude model that accepts `effort`, the parameter controlling how many tokens a response uses. No other model limited to extended thinking supports it. Anyone building on this combination should know the model's lifecycle status: Claude Opus 4.5 is deprecated on Anthropic-operated platforms. That status does not fix dates everywhere, because partner-operated platforms set retirement schedules of their own.